**Creating subagents in code instead of in files**

A developer who wants to build subagents dynamically, without relying on files on disk, can write their definitions directly in program code. The TypeScript Claude Agent SDK introduced this programmatic approach in release 0.1.0 through an option named `agents`. Setting `maxTurns` or `skills` on a custom agent definition became possible in a subsequent release, 0.2.10, which added both as configuration options.